**`completed` and `failed` as a first tool result (Claude Messages API)**

The `status` values `completed` and `failed` mark a tool call as ended, the second with an error. On the Messages API, any tool that your application runs can use either value in its first `tool_result`. Such a call never becomes async, so it doesn't need the wait tool (`wait_20261101`, which Claude calls to wait for slow results) in `tools`.

```json
{ "type": "tool_result", "tool_use_id": "toolu_01", "status": "completed", "content": "All tests passed." }
```